**Q: I'm fairly new to Cowork. Someone told me I can ask Claude to edit the session's CLAUDE.md file and that will update my global instructions. Does that work?**

Not anymore. Claude Desktop v5.1231.0 (2026-11-10) changed Cowork so that edits Claude makes to a session's CLAUDE.md no longer update your global instructions. The advice you heard describes how Cowork behaved before that release. Since the change, having Claude rewrite that file during a session leaves your global instructions as they were. When you want to change the global instructions, use Settings in Claude Desktop.